Managed Agents has fast mode, the Claude option for up to 2.5x higher output tokens per second, on two platforms:

| Platform | Model | Status |
| --- | --- | --- |
| Claude API | Claude Opus 5.5 | Available |
| Claude API | Claude Opus 5 | Research preview |
| Claude Models on Google Cloud (Anthropic managed) | Claude Opus 5.6 | Available |
| Claude Models on Google Cloud (Anthropic managed) | Claude Opus 5.5 | Available |

Claude Models on Google Cloud (Google managed) and Microsoft Foundry list fast mode only for the Messages API.